Halfway through a sprint, a developer on a podcast-production app learns that one of the team's vendors hosts its tools on a server meant for AI assistants. The app already calls the Claude API. Her question is which Claude Platform feature links Claude to that server.

The feature is the MCP connector API. A developer uses it to connect Claude to third-party remote MCP servers, which are servers that companies deploy to give remote access to services and tools through the MCP protocol. The vendor supplies the server, and Anthropic's MCP connector is how the app reaches it from the Claude API.

She still needs material from the vendor: the documentation for that specific server, the necessary authentication credentials, and its connection instructions. She should also review the server's security practices and terms first, and connect only if she trusts it.